Beyond showing an approach, an Anthropic Cookbook notebook is expected to say why that approach works and when it should be used, to note its limitations and other considerations, to give readers knowledge that transfers, and to select an appropriate model. An auditor finds these five expectations under the heading Content Quality in the checklist of the cookbook-audit skill, which is kept in the anthropics/claude-cookbooks GitHub repository.